Dele is a singer-songwriter who has finished an album and has nothing started for the next one. Auditioning single samples has not helped, because he gets ideas from hearing several sounds that belong together.

The Create tool in the Splice MCP Server suits his problem. It builds stacks, which are groups of complementary sounds, and Splice's listing on the Claude marketplace says that these stacks "can inspire your next project." The server's tools draw on Splice's catalog of royalty-free samples.

Create differs from the other tool that the listing describes, Describe a Sound (Beta), which searches in natural language for just the right sound. Since Dele wants a combination of sounds as a starting point, Create is the closer match. He can add Splice from its marketplace listing with the "Add to Claude" link.